Counsel who rebuild a matter timeline need to see how the new build differs from the last one. An incremental procedure handles this whenever a matter already has a `chronology.md` file. The earlier version is read first, a fresh chronology is assembled from whatever sources are current, and the two are compared. The old version number is kept, the new file is numbered `v[N+1]`, and the user receives a summary of the changes. These are the instructions that the /chronology skill gives Claude in the litigation-legal plugin of Anthropic's anthropics/claude-for-legal repository on GitHub.